# How to send a first Claude API request from Ruby

The Anthropic Ruby SDK is the `anthropic` gem, a library for calling the Claude API from applications running Ruby 3.2.0 or higher.

**1. Install the gem.** Bundler adds it to the application's `Gemfile`:

```bash
bundle add anthropic
```

The gem includes comprehensive types and docstrings in three formats: YARD, RBS, and RBI. Its HTTP transport is `net/http` from Ruby's standard library, and the `connection_pool` gem supplies connection pooling.

**2. Create a client.** `Anthropic::Client.new` accepts an `api_key` argument. When the argument is left out, the key comes from the `ANTHROPIC_API_KEY` environment variable, so the explicit form below is equivalent to the default.

**3. Send a message and print the reply.**

```ruby
anthropic = Anthropic::Client.new(
  api_key: ENV["ANTHROPIC_API_KEY"]
)

message = anthropic.messages.create(
  max_tokens: 1024,
  messages: [{role: "user", content: "Hello, Claude"}],
  model: Anthropic::Model::CLAUDE_OPUS_5_6
)

message.content.each do |block|
  puts block.text if block.type == :text
end
```

The loop walks the blocks in `message.content` and prints those whose type equals the symbol `:text`. The model can be named with the constant shown here or with a symbol such as `:"claude-opus-5-6"`.

**4. Check the kind of key in use.** A personal key or service account key that is scoped to the organization requires one more piece of information: the workspace ID, sent in the `anthropic-workspace-id` request header.